The founder of a tutoring startup is about to sign an agreement with an AI supplier. She isn't a lawyer, and she wants to know whether her governance tool will let her go straight through or slow her down.

According to the cold-start interview of the ai-governance-legal plugin (Anthropic's claude-for-legal repository), it will pause. For users who identify as non-lawyers during setup, the plugin says it stops before steps that have legal consequences. It names three examples: approving an AI use case for deployment, signing a vendor AI agreement, and certifying an impact assessment. At such a point it asks whether she has reviewed the matter with an attorney, and it puts together a short brief "so the conversation with them is fast." This applies to non-lawyers with attorney access and to those without regular access.